A single request to an agent built on the Claude API can turn into many separate subagent conversations, and token usage multiplies as a result. This is the cost of fan-out, the splitting of a task among parallel subagents. Developers should therefore ask whether the work justifies the expense before enabling the session-level switch that makes fan-out the default, known as an orchestration mode.